**Five experiments queued. Five approvals?**

One. When latency testing of a Claude API application needs several billed runs, get a single overall budget approved for the set instead of collecting a yes before each run. That budget covers every run that falls inside it and nothing past it, so spending beyond the amount needs a new yes.

Each run still gets its one-line description: what will execute, the request count, the rough duration, and the credential variable and base URL. If the person paying already named a budget at the outset, that line is all they need to see.